Shoppers at an online bookstore say checkout hangs, but mean response time has hardly changed and the availability figure is green. Rafael, the oncall engineer, cannot square the complaints with his dashboards.

The `incident-investigate` checklist in Anthropic's claude-tag-oncall plugin explains both blind spots. Averages hide tails: mean latency barely moves when 2% of requests take 30 s. It advises looking at p99 and max, and at the count of requests over an absolute bound, for example >5 s.

Success-rate monitors can also miss the failure entirely. Many "availability" ratios count only 5xx responses. Timeouts surfaced as 499/504 at a proxy, 4xx from auth or quota failures, and requests that never arrived are invisible to them. The checklist says to ask what the numerator and denominator literally count, which is the question Rafael needs answered about his green figure.